**Q: If I type `/feedback` in Claude Code, does Anthropic get just my comment? I thought `/bug` or `/share` might send less.**

It gets more than your comment. Running `/feedback` sends Anthropic a copy of your conversation history, including code. The `/bug` and `/share` commands submit through the same path, so they aren't a lighter alternative. Transcripts shared through any of the three are retained for 5 years.

To opt out, set the environment variable:

```
DISABLE_FEEDBACK_COMMAND=1
```

One exception: with a third-party provider such as Amazon Bedrock or Google Cloud's Agent Platform, or with no Anthropic credentials configured, `/feedback` writes the report to a local archive instead of sending it.